The result size limit for MCP elicitation in a Claude chat conversation applies to each result that a remote MCP server returns when it asks the person for input during a tool call. On specification version 2026-07-28, one result should stay under 32 KiB, and its `requestState` counts toward that size. An oversized result has two possible consequences: Claude can cancel the request without showing it, or the tool call can fail.